Claude for Small Business offers jobs such as planning payroll, closing the month, and chasing invoices. These are examples of what a user can pick after enabling the package in Claude Cowork and connecting their tools. The user keeps the final say: approval is required before anything sends, posts, or pays.